# The CRM Tag of the Zoom Revenue Accelerator API

The partner-built Zoom plugin in the anthropics/knowledge-work-plugins repository includes an endpoint inventory for Zoom Revenue Accelerator that mirrors Zoom's official API Hub OpenAPI document. The inventory groups operations by tag, and the CRM tag holds 12 of them. Every one sits under the `/zra/crm/` prefix on the base URL `https://api.zoom.us/v2`, and none carries a Deprecated label.

Eight of the twelve operations come from a regular pattern. Four kinds of CRM object each have a path of their own: accounts, contacts, deals and leads. A GET request to the path retrieves records of that kind, and a POST request to the same path bulk imports them.

| Object | Path | GET operation ID | POST operation ID |
|---|---|---|---|
| Accounts | `/zra/crm/accounts` | `getCrmAccounts` | `bulkImportAccounts` |
| Contacts | `/zra/crm/contacts` | `getCrmContacts` | `bulkImportContacts` |
| Deals | `/zra/crm/deals` | `getCrmDeals` | `bulkImportDeals` |
| Leads | `/zra/crm/leads` | `getCrmLeads` | `bulkImportLeads` |

An operation ID is the name given to one method on one path. Here the names are predictable: the read operations join `getCrm` to the object name, while the import operations join `bulkImport` to it and leave out the `Crm` part.

Three further operations share `/zra/crm/settings` and deal with the CRM API connection. The twelfth is `GET /zra/crm/tasks/{taskId}`, whose operation ID is `getAsyncTask` and whose job is to poll the result of an async task. It is the only CRM path that contains a path parameter.

Scope names are defined per operation, and the plugin's reference advises checking the API Hub operation page for the exact scopes before implementation.